# Troubleshooting: a Claude Tag channel manager can't change a setting

Claude Tag is Claude working in Slack. A channel manager is a member delegated to configure only the channels assigned to them.

**Symptom: the Configure page shows no manager cards.**
An active manager sees three kinds of cards on the channel's Configure page: **Default model**, repositories, and access bundles. If they are missing, open the channel's page in Claude admin settings and select **Add managers**. A directly added person labeled **Not in effect** is on an access level that can't use the role. Move them to **Custom roles** on the Members page, or through a mapped group if an identity provider manages levels, then have them reopen the Configure page.

**Symptom: the cards appear, but an action is unavailable.**
The action may be outside the role. In assigned channels, a manager can create a bundle for the channel, edit credentials or plugins in a bundle created for it, and set the default model, repositories, channel instructions, and **How Claude participates**. A manager can't:

- pair a workspace
- edit a bundle's repositories, domains, or instructions
- add, delete, or change channel rules
- set guest channels to **Full access** or back to **Inherit**
- change other settings on a scope's page, such as the **Enable Claude Tag** switch
- add another channel manager

**Symptom: asking Claude in a thread to change the default model doesn't work.**
Check the scope's **Channel member edits** setting. Owners, managers, and members can all set the default model by asking in a thread, unless that setting is **Block**. A manager can set the model from the Configure page. **Block** also stops ordinary members from changing **How Claude participates** or setting channel instructions, while managers can still edit instructions.